**Q: After Step 3 of the clinical-trial-protocol skill passes its checklist, the protocol should cover Sections 1-7, correct?**

Correct. The quality checks for Step 3 (Intervention Details) of the clinical-trial-protocol skill, in Anthropic's anthropics/healthcare repository, include the item "Total protocol now contains Sections 1-7". Sections 1-5 come from the protocol foundation written in Step 2, and Step 3 contributes Sections 6-7.

Two related items sit on the same checklist. Claude is told to confirm that the content was appended successfully to the existing protocol draft, and that the protocol metadata was updated correctly. That metadata is kept in `waypoints/02_protocol_metadata.json`, where Step 3 sets `step_3_status` to "completed" and `protocol_status` to "intervention_complete".